# Questions about Claude Code workflows in background and cloud sessions

A dynamic workflow is a script, written by Claude, that runs many subagents in Claude Code.

**Does a run keep going when I background the session or exit?**
Not by itself. A `Workflow` call from Claude has to relaunch it, and that call replays the run from its saved results.

**I chose `Move to background and exit`, and the run hasn't moved. What next?**
Ask Claude in the background session to relaunch the workflow. The same applies if you backgrounded the session. Your permission mode determines whether Claude Code wants approval first. A session waiting on that approval appears under `Needs input` in agent view, and you answer by attaching to it.

**Will a run in a background session wait out my claude.ai usage limit?**
No, the affected agent fails. Pausing requires a claude.ai subscription without usage-based billing, plus either an interactive terminal session (v2.1.271 or later) or a local session you started in the Desktop Code tab (v2.1.319 or later), among other conditions. Background sessions are excluded, as are `claude -p`, the Agent SDK, and Remote Control or agent team teammate sessions.

**My cloud session's VM was reclaimed. Is the completed work gone?**
Claude Code also saves a cloud run's results with the conversation history, which outlasts the VM. After you reopen the session and ask Claude to relaunch, completed agents still hand back their saved results.

**What if the saved results can't be found at all?**
The relaunch fails with `nothing to resume`, whether the session is local or in the cloud. Claude Code won't restart the run unprompted, so ask Claude to start the workflow over as a new run.